**My team ships agents, so I care about real production work. Which part of Code with Claude Tokyo was aimed at that, and is it only Anthropic staff presenting?**

The topic area you want is Claude Platform, one of three that Anthropic listed for Code with Claude Tokyo on 10 June 2026, alongside Research and Claude Code. Anthropic described it as covering how teams build production-grade agents on the Claude Platform. It is not limited to Anthropic staff. The content comes from two groups: the engineers behind the Claude Platform and the companies shipping with it. The event page also featured Angela Jiang, listed as Head of Product for Claude Platform at Anthropic.